Keeping sellers constantly generating pipeline, that is, a steady supply of prospective deals, is the stated goal behind one feature of a public sector sales plugin for Claude. Opportunities are not only flagged but also routed into the workflows of the people using it, according to the vendor. The vendor is Pursuit, which makes this claim on its page in the Claude marketplace on claude.com.